# Briefing: the check-in that closes the single-agent-loop-kit audit

**Context.** Anthropic's single-agent-loop-kit helps move a router-plus-subagents system toward one agent loop. In Step 0 of its skill, the audit, Claude gives every agent a verdict (such as `fold`, `as-tool` or `keep`) and writes a plan. The step finishes with a check-in to the person, which follows the layout in the skill's `SKILL.md` and has parts named Found, Recommend and Need.

**Found.** Claude is to report three things here:

- the verdict table, with one line per subagent and the single strongest piece of evidence for each
- the verdicts it is least sure of
- how many questions are open that only an owner can answer, with a note that they are in `PLAN.md`

**Where the owner questions live.** The plan has a section called "Open questions for owners". It gathers conflicting rules, unclear ownership, and tools that could return less. The last kind arises when a subagent seems to need its own context because it reads a lot, but a tool that filters, searches or paginates might make a fold the better plan.

**Recommend.** Claude states the order in which it would work through the plan and explains why.

**Need.** Claude asks one question: "Are these verdicts right?"

**The rule that governs what follows.** The skill's wording is "Do not build on a verdict the person has not seen." After the person agrees, Claude ticks "Verdicts agreed" in the status list of the plan.